Launch day is close for a meal-prep planner on Claude Fable 5.2, and long chats keep dying with 400 errors. The app regenerates its `system` prompt with the current pantry list on each request and squeezes old turns into a summary on the client.

Those habits invalidate thinking blocks. When code edits earlier messages, rebuilds `system` or `tools`, or compacts on the client between requests, the `thinking` blocks after the changed content become invalid. Sending one back to Claude Fable 5.2 returns a 400 error under the default `prefix_mismatch_behavior` of `"error"`.

Setting `prefix_mismatch_behavior: "drop_block"` makes the API drop the invalid block instead. It is a stopgap, because dropping blocks can raise output tokens. To locate the edits, run a session with that setting and the `thinking-binding-controls-2026-08-01` beta header, log `input_transformations`, and fix each `prefix_binding_mismatch` entry until the history is append-only.